Moving from a laptop prototype to production, the developer of a parking-permit portal has to decide where the key that signs its agents' tokens will live, and what value to type in for each choice.

Self-hosted Claude Managed Agents offers three options, and only one may be used:

| Setting | Value it takes |
| --- | --- |
| `agent_identity.key_file` | The path of a PEM private key |
| `agent_identity.key_secret` | The name of the secret holding the PEM private key in your secret manager, without `secret_store.prefix` |
| `agent_identity.kms_key.key` | An ARN when `kms_key.provider` is `aws_kms`, or one key version's resource name when it is `gcp_kms` |

With the prefix `cma/` and a secret called `cma/signing-key`, `key_secret` is `signing-key`. When switching from the prototype's file to a secret or a managed key, remove `key_file`. The server also needs `agent_identity.issuer`, the URL that tokens carry as `iss`.